A chief technology officer has budget for one more initiative and must decide between a faster code-writing agent and better protection for production. Delivery Hero chose to fund both. The Claude customer story reports that the team was investing in agent-driven operations and safer rollouts alongside expanding what Herogen, its autonomous software delivery agent, can build. The reason was a shift in the bottleneck. Rodrigue Schäfer, Vice President of Platform, held that as agentic engineering speeds up development, the constraint moves downstream. In his words, five times more changes would mean "five times more incidents if the change failure rate remains at the same level." Herogen was already producing more than 100 merged pull requests per day.